The Business Associate Agreement (BAA) that an organization signs with Anthropic determines how it sets up HIPAA readiness, the arrangement for processing protected health information (PHI) on the Claude API. With Anthropic's standard BAA, an eligible organization enables HIPAA readiness directly in the Claude Console. With a negotiated BAA, the organization works with its Anthropic account team instead. Both paths close if Anthropic holds a record that the organization doesn't process PHI.